Two problems trouble a baker who rents out the flat above her parents' old home in Girona. She fears missed rent, and she expects friction with the people next door and with the building's association of owners. She asks whether a single insurance product could address both.

ARAG Home Rental, designed for landlords of residential properties in Spain, combines unpaid-rent protection with legal assistance. According to the Claude marketplace listing for the ARAG Spain connector, that assistance extends to tenancy disputes, property-damage claims, repair and maintenance services, neighbours, owners' associations and other landlord-related issues.

Whether her particular case would be covered is a separate question. Cover, limits, deductibles and exclusions are subject to the General and Particular Conditions, so those terms determine what ARAG Home Rental would protect in her situation.